A contractor forwards a message to Elena, who runs the client's Linux fleet: Claude Desktop told him to `Ask <host>'s administrator to let Claude's server run` when he opened an SSH remote session. Elena needs to know what permission is being requested.

As the host's administrator, she has to make sure that the SSH user can run programs from `~/.claude/remote`. The code under **View details** on the card narrows down what is in the way. Causes include:

* A home directory mounted `noexec`, for either `[SERVER_NOT_RUNNABLE]` or `[SETUP_DIR_NOEXEC]`.
* Security software on the host, for `[SERVER_NOT_RUNNABLE]`.
* A restricted login shell, for `[SETUP_DIR_NOEXEC]`.

The contractor's details show `[SETUP_DIR_NOEXEC]`, so Elena checks the mount options of his home directory and whether his account has a restricted login shell.